Four questions come ahead of any data pull when a payroll run is being prepared. Which inclusive dates open and close the period? On what date does the money actually land? Is pay weekly, biweekly, semimonthly or monthly? Does the run cover hourly crew, salaried staff or both? Claude is instructed to settle all four first by the timesheet intake reference of payroll-prep, a skill in Anthropic's Small Business plugin (GitHub repository anthropics/knowledge-work-plugins).